Three kinds of reply to a GitHub issue on Anthropic's claude-cookbooks repository have a written-out sample: acknowledging a bug report, answering a question and declining a cookbook proposal. These samples are labelled Bug Report Response, Question Response and Proposal Decline Response, and they appear in `.claude/commands/review-issue.md`, the file that defines the `review-issue` command for reviewing and responding to issues.